On Monday, a developer at a travel booking company ran a script telling Claude to answer in the language of the question in the support team's Slack channel. By Thursday the stored instructions read differently, although the script had not run again.

A colleague's edit can explain this. Claude Tag, which is Claude working as a teammate in Slack, accepts changes from three places: the Claude Tag API (a beta for Claude Enterprise organizations), claude.ai and Slack. None of them has priority, and whichever change comes later wins. Running this Python SDK request again restores the text, because on a channel that is already set up it replaces the settings sent and keeps the others:

```python
client = anthropic.Anthropic()

channel = client.beta.organization.claude_tag.slack_channels.create(
    slack={"workspace_id": "T01ABCD2EFG", "channel_id": "C05HJKL6MNP"},
    settings={"instructions": "Answer in the language of the question."},
)
```

Another manual edit could still replace it afterward. Claude Tag read-only mode stops most manual changes.